Henrik, a grant writer, has long kept his chats and reference files for each funder grouped together in claude.ai. A coworker says that Claude can now split a list of jobs and run them side by side, yet Henrik's groups do nothing of the kind.

Two different features share a name here. What Henrik uses is a classic project, the earlier kind found in claude.ai chat and Cowork. Classic projects group conversations and reference files, and they have no threads.

His coworker means the newer Claude Code Projects, in public beta on Pro, Max, Ultra, Team, and Enterprise plans. In this kind, a project is one ongoing conversation where Claude coordinates a stream of related work, starting a thread (a separate working session) for each task. To have Claude coordinate work, Henrik needs the newer kind.